**Cache-read share in production agent loops**

Cache-read share is the portion of all input tokens read from the prompt cache. Anthropic aggregated first-party Claude API usage for the 14 days ending August 23, 2026, counting organization-days (one organization's usage on one day) of agent loops that used caching. The median share was 84.2% and the upper quartile was 91.7%. The top decile read 95.9% or more for coding agents, and 94.2% to 94.8% for support, research, data and other agents.